**Block zero is valid JSON, so why would it be the wrong answer? The request had a server tool enabled plus `output_config.format`.**

Valid JSON in an early block doesn't make it the final result. When Claude JSON outputs run alongside server tools such as web search, the response can hold several `text` blocks. An earlier one may contain JSON or ordinary text that Claude wrote around the tool call.

The block to read is the last `text` block. Go through the response content, keep the blocks of type `text`, and parse the final one. In Python or TypeScript, send these requests with `client.messages.create()`, since the SDK parse helpers take the first `text` block.

With web search in particular, the request succeeds, but the JSON carries no citations.